**Q: A memory in our store changed and nobody on the team remembers touching it. Using the Anthropic Terraform provider, how do I see when it happened and who did it?**

The time is on the resource itself. `anthropic_beta_bedrock_memory` has two read-only timestamps in RFC 3339 format: `created_at`, for when the memory was created, and `updated_at`, for when it was last changed.

The author is recorded on the memory version instead. The resource's read-only `memory_version_id` attribute is the `memver_...` ID of the version that holds the memory's current content. Look at `created_by` on the memory version that `memory_version_id` references, and you have who made the last change.